`/cold-start-interview` in the legal-builder-hub plugin (Anthropic's anthropics/claude-for-legal repository) gives Claude an ordered workflow. Claude first runs Part 0, which is the role and integration check, and then asks the five questions, listed as practice type, industry, team and tooling comfort. Next it matches the resulting profile to skills in the registries and recommends a starter pack. Claude shows the SKILL.md summary of every recommended skill, the user picks, and Claude installs the picked skills.